Before the first `terraform plan` against Claude Models on Google Cloud (Anthropic managed) or Claude Platform on AWS, a workspace needs to be in existence for the Anthropic Terraform provider to act in. The reach of the cloud credentials is a separate matter, governed by the cloud's IAM. Pointing the provider at the workspace is done in the provider block, where these platforms take `workspace_id` instead of the `organization_id` that the Claude API requires.